**Q: I'm new to long-running agents and found a folder called `claude-code-config` in Anthropic's cwc-long-running-agents repo on GitHub. What is it, and how am I supposed to use it?**

The `claude-code-config` directory in anthropics/cwc-long-running-agents holds example implementations of long-running agent primitives, written as native Claude Code hooks. The primitives are small mechanisms such as a kill switch, a steering file, a gate on marking tests as passing, and a commit at the end of each session. You use the directory by copying its `.claude/` folder into your own project. Treat that copy as a starting point: the directory's README says to adapt the file paths and matching rules so they fit your project.